# Code Mode is missing and no message explains why

A Claude Code session can start with no Code Mode and also no notice about it. Code Mode is experimental, off by default, and lets Claude write JavaScript that makes tool calls. In the silent case, first run `claude --version` and update if the number is below v2.1.323. Next, look for a `0` that keeps the feature off in your shell, your user settings, or a `--settings` file, and delete it. The variable involved is `CLAUDE_CODE_EXPERIMENTAL_CODE_MODE`, which has to be `1` in the shell or user settings.